Someone with a FINNY account who wants to handle it through plain-language requests in Claude can do so with a connector from the Claude marketplace. Through that connector, the account's campaigns, its website visitor tracking and its prospect uploads become available inside Claude. The marketplace lists the connector under the same name as the service it connects to, FINNY.